`build-report.mjs <flow> --check` runs only the trace lint of the claude-api skill's eval report tooling. The lint examines the traces that the eval runner wrote, and no report is rendered. Here `<flow>` is the flow directory that the full builder normally receives, and the script sits in `shared/evals/report` under the skill's base directory.

```bash
node "<base directory>/shared/evals/report/build-report.mjs" .claude/hillclimb/<flow>/ --check
```